**Subagents for high-volume operations**

Subagents in Claude Code run in their own context window, and one of their most effective uses is isolating operations that generate a lot of output. Running tests, fetching documentation, and processing log files can all consume significant context. When a subagent does the job, the verbose output remains in its context, and the main conversation receives just the relevant summary. A prompt for this pattern:

```text
Use a subagent to run the test suite and report only the failing tests with their error messages
```